**Existing listings in the Claude directory**

The Claude directory's existing skills, connectors, and plugins required nothing new from their developers when the directory submission portal launched. Anthropic's September 25, 2026 announcement of the portal told developers: "If you have an existing skill, connector, or plugin on the Claude directory, you do not need to make any changes." The portal is the new tool for submitting plugins to the directory.